`--system-prompt-snapshot off` tells Claude Code to build the system prompt afresh for every request, in place of reusing the copy recorded on the conversation's first request. The flag requires Claude Code v2.1.257 or later, and its default value is `on`. A typical use is refining prompt wording over several `--continue` runs, where each edit should reach Claude without waiting for compaction.

```bash
claude --continue --append-system-prompt "Draft rules" --system-prompt-snapshot off
```